A developer at a logistics company wants Claude to use an internal parts-lookup tool on dispatchers' computers, without depending on the internet. He has a rough script and wonders how to turn it into something colleagues can install.

What he is describing is a desktop extension: a local MCP (Model Context Protocol) server that runs on the device inside Claude Desktop. It suits local tools and custom integrations with internal systems. Authoring one follows four stages:

1. Build the MCP server.
2. Bundle it with MCPB (MCP Bundles), the packaging format for desktop extensions.
3. Test it locally.
4. Deploy it to the organization.

The MCPB documentation lives at github.com/modelcontextprotocol/mcpb. On Team and Enterprise plans, the organization can upload its own extensions, and dispatchers then install his from **Browse extensions** in the Claude desktop app.